**Does the k12-teacher-skills repo say anything about who is welcome to take part?**

It does. The Code of Conduct of Anthropic's GitHub repository anthropics/k12-teacher-skills, which holds the agent skills included with Claude for Teachers, opens with a commitment to provide "a welcoming and respectful environment for everyone who participates in this project." That commitment holds regardless of age, body size, disability, ethnicity, gender identity and expression, level of experience, nationality, personal appearance, race, religion, or sexual identity and orientation. Because level of experience is on that list, a first-time contributor is covered by the same promise as a long-standing one.